Consider a project file that was indexed for search months before a Claude Enterprise organization added its own key. That indexed content remains under Anthropic's key until it is updated or deleted, so a revocation of the organization's key won't lock it. More broadly, anything written before a customer-managed encryption key (CMEK) takes effect is encrypted with Anthropic's key rather than the customer's.